An engineering manager wants an AI system that can take on long development tasks and also talk clearly with the developers who work beside it. She is checking what Anthropic claims on both points for its models on Google's cloud.

Anthropic's Claude on Google Cloud page addresses them in two of its use cases. Under AI agents, Anthropic says that Claude is built for agentic workflows and that it combines strong reasoning with the conversational quality needed for seamless human-agent collaboration. Under coding, Anthropic says that Claude handles complex engineering tasks that would take hours or days, and it credits top-tier performance on code, math, and reasoning. These are Anthropic's statements about Claude in general, with no particular model version named, so the manager should record them in her notes as the vendor's claims.